**Same request, different model: does the effort level carry over?**

*I swap model names in one shared function and never pass effort. Am I comparing Claude Fable 5.2 and Claude Sonnet 5.6 on equal footing?*

You aren't. The effort parameter steers how much a model with adaptive thinking thinks, and its Claude API default is set per model. Claude Fable 5.2 defaults to `high`, the only model in the current lineup to do so. Claude Opus 5.6, Claude Sonnet 5.6 and Claude Haiku 5.5 all default to `medium`, as does the legacy Claude Opus 5.5. To compare at one level, set effort explicitly.

One caution for a shared function: a Claude model that has no default effort value doesn't support the parameter at all.